Ingrid, a help desk lead at a water district, installs Claude Desktop on a spare laptop to see what staff will get. The app goes to claude.ai, and nothing in it reflects the district's setup.

This is how a fresh install behaves: Claude Desktop connects to claude.ai until it is told otherwise. The bootstrap address is the value that points the app at Claude for Government. The agency's settings then arrive at sign-in, so Ingrid doesn't enter them on the laptop herself.

For one machine, she opens the app without signing in, turns on Developer Mode from the Help menu, and opens Configure Third-Party Inference from the Developer menu. She enters the bootstrap address under Source and applies the changes. After the app restarts, she chooses Sign in with your organization. For a whole fleet, the address is delivered as device policy.